**Q: The customer sent a new revision of the drawing halfway through negotiating. Can we treat that as one more counter and reuse the hours we already have?**

A: No. The Claude for Manufacturing `quote-build` skill states that a drawing revision is not a counter, a counter being a customer's pushback on an existing quote. A new drawing revision can change what every operation cuts, so the job goes back to `rfq-to-quote` step 7 for a new geometry estimate and a new Gate 3, and the hours are derived again. The skill compares the shortcut to another error: pricing a new revision on the old revision's hours is "the same mistake as pricing it on a superseded routing." A price counter differs, since nothing about the part changed and the hours step is never re-run.